**New to plugins here, so sorry if this is basic. PrivCo Data comes with something called privco-mcp-search. What is that for?**

privco-mcp-search is the skill inside PrivCo Data, the Claude marketplace plugin for PrivCo private-company intelligence. A skill is a set of instructions for Claude, and this one tells Claude how to use the PrivCo MCP tools correctly for company, people and funding queries. Those tools are named with this pattern, where the asterisk stands for the rest of each tool's name:

```
mcp__privco-data-mcp__*
```

The plugin's other component is the Privco Data MCP server, which runs on your computer. The skill also covers the non-obvious filter semantics of the tools.